To give a birdwatching-trip planner current trail conditions, a developer has been pasting text from park websites into each message by hand. He'd prefer that the agent search and read those pages itself. The agent runs on a self-hosted Claude Managed Agents server.

Web tools cover this job, since they let agents search or fetch. On a self-hosted server they have to be turned on first, and until that's done the agent can do neither. If someone else runs the server, that request comes before any work on the agent.

There's a second condition. The server's inference provider determines which web tools exist. Before designing the planner around both searching and fetching, the developer checks which tools his server's provider offers. The hosted Tools guide explains how to choose built-in tools or add custom ones for the agent.